Halfway through a sentence, the ticket summaries on an IT helpdesk dashboard simply stop. The cause is a line of code that keeps the first 200 characters of whatever Claude Haiku 5.5 (`claude-haiku-5-5`) returns, added because the full text was longer than agents wanted to read between calls.

Chopping the text afterwards treats the symptom. On Claude Platform, a developer who wants shorter responses uses prompt engineering, meaning that the prompt itself is written to guide the model toward the desired length. Current Claude models such as Claude Haiku 5.5 give engaging responses that suit rich, human-like interactions, so a dashboard that needs brevity should ask for it.

The helpdesk prompt could say:

```
Summarize this ticket in two short sentences: the problem, then what the user already tried.
```

The developer can try this wording in the browser with the Claude Console at platform.claude.com.